A wedding planning app drafted toasts for hundreds of couples in one bulk job, and the Nguyen-Park couple received a toast meant for someone else. The Go code had matched the fifth answer to the fifth submission with a counter.

Message Batches API results arrive in any order, so position says nothing about which request an item answers. In the Go SDK, every item from `stream.Current()` has a `CustomID`, the label set when the request was submitted, and a `Result`, which holds the outcome.

```go
stream := client.Messages.Batches.ResultsStreaming(ctx, batch.ID, anthropic.MessageBatchResultsParams{})
defer stream.Close()
for stream.Next() {
    result := stream.Current()
    if r, ok := result.Result.AsAny().(anthropic.MessageBatchSucceededResult); ok {
        fmt.Println(result.CustomID, len(r.Message.Content))
    }
}
if err := stream.Err(); err != nil {
    log.Fatal(err)
}
```

The app sets each request's `CustomID` to its wedding record's ID and saves each toast under `result.CustomID`.